`CLAUDE_CODE_DISABLE_LOOPED_CROSS_CERT_DROP` is a Claude Code variable added in version 2.1.316 on October 31, 2026. It keeps system cross-certificates that certify each other in a loop. The variable is meant for servers whose private certificate authority (CA) needs one of those looped cross-certificates.